To tell an idle session apart from a failed vault credential refresh, a Claude Managed Agents webhook handler has to look inside the nested `data` object. Two fields in the JSON payload share the name `type`. The outer one reads `"event"`, so branching on it separates nothing. The inner one holds values like `session.status_idled` or `vault_credential.refresh_failed`, and the handler's switch belongs there, on `data.type`. This abridged payload shows both:

```json
{
  "type": "event",
  "data": {
    "type": "session.status_idled"
  }
}
```